**Token usage reporting in the Claude Agent SDK**

The Claude Agent SDK reports usage at two levels. Each assistant message carries token counts for its step, meaning one request/response cycle inside a `query()` call. The result message carries `total_cost_usd`, a cumulative cost estimate, along with a per-model cost breakdown. The TypeScript and Python SDKs rest on the same underlying cost model and give the same granularity. They differ only in field names and in where the per-step usage is nested. The cost figures are client-side estimates rather than authoritative billing data.